A skill (a packaged workflow that Claude loads when needed) can reach people in a Claude Enterprise organization by four routes: an Owner uploads it for every member, a member hands it to specific colleagues, a member shares it with a whole group, or a member submits it to the organization library. Each route has its own control, named in the same order Owner provisioning, Skill sharing, Share with groups, and Publishing. How an organization sets those four is its posture for the spread of customizations.